Every message to a bike-share support bot begins with the same 1,300 tokens of fare rules and station policies. The developer, running Claude Opus 4.8, wonders whether that block is too short to reuse between requests and considers padding it with filler text.

Padding is unnecessary. Prompt caching reuses the prefix of a prompt, its unchanged opening part, across requests, and it applies only once the prompt reaches a minimum length. At its launch on May 28, 2026, Claude Opus 4.8 had a minimum cacheable prompt length of 1,024 tokens, lower than on Claude Opus 4.7. A 1,300-token block clears that threshold, while an 800-token block would not. The 1,024 figure should not be carried over to Claude Opus 4.7. The price of a cache read also differs by model, so savings need estimating for the specific model in use.